A data engineer notices that an upload which froze halfway was cut off after roughly five minutes, while a slow report query on the same setup kept waiting for its answer. Both went through srt-proxy, the standalone HTTP proxy of Anthropic's Sandbox Runtime, which treats the two cases differently. When a request is not all in, or is held back, or when a client leaves a response, the proxy closes the tunnel 300 to 360 seconds after anything last moved on it. The frozen upload matched the first condition. The query did not match any of them, because a request that has arrived whole may wait for its response.